Whether a Claude Enterprise download needs JSON parsing depends on what was requested. When the reply is an object with one version's text in `content`, plus a `title` such as "Dashboard Requirements Draft" and an `artifact_type` such as `text/markdown`, the client called the Compliance API's Download artifact content endpoint. When the reply is raw bytes arriving in chunks, ready to be written to disk, the client called Download file content, which streams the stored file as binary.